**Why a trusted path isn't trusted in a second distribution**

A developer who has approved `/home/you/project` in Ubuntu will find that the approval doesn't apply in a different WSL 2 distribution, nor at the same path on Windows. Claude Code Desktop ties each approval to the combination of one distribution and one folder. The approval is given in the workspace trust dialog, which Desktop shows for the first WSL session in a folder.